# Decision guide: reading cost and usage in Claude Code after 2.1.326

Claude Code 2.1.326, dated November 16, 2026, altered several things that affect what you spend and what your numbers show. Find your question below.

**You want to see either plan limits or spending first.** For subscribers in fullscreen mode, `/usage` was reordered to put the plan limit bars ahead of session cost. Use `/usage` when the question is how close you are to a limit. Use `/cost` when you want the cost at the top, because that command kept starting with cost.

**You are deciding whether to stay in plan mode through a long conversation.** Automatic compaction is the compaction that Claude Code starts without your running `/compact`. In plan mode it was changed to use whichever model is answering you, for example Opus when you use `opusplan`. It can cost more for that reason, so include it in your estimate.

**You want work to resume after a usage limit.** The option "Continue automatically at usage limit" waits and then continues. Since 2.1.326, a login that changes or ends during the wait makes it stop with a notice, and nothing is sent. Leave your login as it is if you are counting on the continuation.

**You track adoption through OpenTelemetry.** Cowork cloud sessions began holding an organization's export until the first turn, and a session that gets no message sends nothing at all. `claude_code.session.count` can be lower for this reason, so be careful when comparing periods from before and after the release.